**Identifying an ID by its first characters when using Claude Tag**

An ID that begins with `C` or `G` fits the form of Slack's own channel ID in the beta Claude Tag API for Claude Enterprise organizations. One beginning with `T` fits Slack's own workspace ID, and `E` marks an Enterprise Grid. A value that starts with `wrkspc_` names a Claude Platform workspace and is unrelated. To find the workspace ID in Slack's API, look for the team ID, because "team" is that API's name for a workspace.